A developer at a tutoring company wants her scheduling service to slow down before Zoom starts rejecting calls. The REST API rate-limits reference in the Zoom plugin (`partner-built/zoom-plugin` in Anthropic's knowledge-work-plugins repository) shows a pattern called `callAPIWithMonitoring`. After each Zoom API call it reads four response headers: requests remaining in the current window, the window's maximum, the rate-limit category, and the limit type. When fewer than 10% of requests remain, it throttles proactively by pausing for 1000 ms.

```javascript
async function callAPIWithMonitoring(url, options) {
  const response = await fetch(url, options);
  
  const remaining = parseInt(response.headers.get('X-RateLimit-Remaining'));
  const limit = parseInt(response.headers.get('X-RateLimit-Limit'));
  const category = response.headers.get('X-RateLimit-Category');
  const type = response.headers.get('X-RateLimit-Type');
  
  console.log(`[${category}/${type}] ${remaining}/${limit} remaining`);
  
  // Proactive throttling
  if (remaining < limit * 0.1) {  // Less than 10% remaining
    console.warn('Approaching rate limit - throttling requests');
    await sleep(1000);  // Slow down
  }
  
  return response;
}
```

With a limit of 60, the pause begins once fewer than 6 requests are left.